**Fewer bash commands for file work in Claude Code**

Two Claude Code releases in early 2026 moved Claude away from shell commands for file work. On January 28, 2026, version 2.1.21 targeted cat, sed and awk, favoring the Read, Edit and Write tools. On February 4, 2026, version 2.1.31 cut down on unnecessary use of `cat`, `sed`, `grep` and `find` by revising the system prompts, which then pointed more clearly to the dedicated tools Read, Edit, Glob and Grep.